Seven workspaces exist in a construction firm's Slack Enterprise Grid, one for each major building project, but the developer's inventory of Claude settings shows five. Paging through the results again changes nothing.

The inventory comes from List Slack Workspaces in the Claude Tag API, a beta that only Claude Enterprise organizations can use. That API leaves out any Grid workspace that isn't set up, which is a likely reason for the shortfall. The place to look for the missing two is claude.ai.

For the workspaces that do appear, the routine stays the same: call List Slack Workspaces with `include_inherited` set to `true`, then call List Slack Channels for each one with its `slack.workspace_id`, not its `slws_` ID. Because the firm connected a Grid, the developer also lists the channels stored under the Grid's ID, and finishes with the claude.ai check.